**Arguments for MCP prompt commands**

MCP prompt commands in Claude Code, which come from prompts that an MCP server exposes, take their arguments after the command, separated by spaces. The first example passes one argument, `456`, to the `pr_review` prompt on a server named `github`. The second passes two, `login-bug` and `high`, to the `create_issue` prompt on a server named `jira`.

```text
/mcp__github__pr_review 456
```

```text
/mcp__jira__create_issue login-bug high
```